Is `claude-mythos-preview` supported when an agent's multi-agent program is executed in Claude Managed Agents (beta)? Yes, and so are three other Mythos models: `claude-mythos-5`, `claude-mythos-5-1`, and `claude-mythos-5-2`. In the Fable family, `claude-fable-5`, `claude-fable-5-1`, and `claude-fable-5-2` have support. These seven stand alongside a number of Opus, Sonnet and Haiku models on the list of supported models for workflow runs, the name for such executions.